**Claude made me a web page artifact that's all text. Tab jumps right past it and the arrow keys do nothing. Is my browser misconfigured?**

What you describe matches a known limitation of Claude artifacts. When Claude writes an artifact as a web page and that page contains no links or buttons, Tab skips over it, and the arrow keys won't scroll it. A separate cause applies in Safari, where Tab can skip buttons and links that do exist; Option+Tab handles that case. Anthropic wants to hear about things that don't work with a keyboard or screen reader, and the Claude Help Center explains how to get support.